# Decision Guide: Adding a Probe SDK Preflight Gate to a Zoom Web Integration

The Zoom plugin, a partner-built Claude plugin in Anthropic's knowledge-work-plugins repository, describes a pattern called the "Probe SDK Preflight Readiness Gate". It places a Zoom Probe SDK check in front of the point where users join or start. Three questions help decide whether and how to adopt it.

## Does the need match?

The pattern fits when one of these statements describes the project, according to the plugin's use case:

- Support workflows call for structured diagnostics.
- Failed joins and low-quality first-minute experiences should be reduced.
- A clear pass/warn/fail decision is required before Meeting SDK or Video SDK UX is launched.

## Which skills apply?

The skill chain is the list of plugin skills used for the task. It begins with `probe-sdk` and ends with `zoom-general`. Between them is one either/or choice.

| SDK to be launched | Skill chain |
|---|---|
| Meeting SDK | `probe-sdk`, `zoom-meeting-sdk/web`, `zoom-general` |
| Video SDK | `probe-sdk`, `zoom-video-sdk/web`, `zoom-general` |

## Are the risks acceptable?

Three risks are listed for the gate. Two of them involve change: renderer and report schema drift from one version to another, and browser support that shifts over time. The third involves the implementation itself, since incomplete cleanup can leave residual device or network usage behind. A team weighing the pattern should count all three alongside the needs above.